Batch processing runs large volumes of Claude requests asynchronously. It is the Claude Platform feature meant for work that doesn't need real-time responses. Message streaming serves a different purpose, delivering one Messages API response incrementally as it is generated. When the number of requests is high and an immediate reply isn't required, batch processing is the one to use.